Before adding reasoning to a candle maker's reorder helper, a freelancer wants a rough reference point: will deliberation swallow most of the tokens that Claude writes?

Anthropic's inventory agent is a close cousin. It is a Python tool loop on the Claude API with adaptive thinking and one `get_record` tool. In one run on Claude Opus 5.5 it printed these totals:

```text
Turn: 595 output tokens, 99 for thinking
Turn: 733 output tokens, 148 for thinking
```

The first line is the question about whether MUG-7 sells out, and the second is the MUG-9 follow-up. Thinking was a minority of output both times, 99 of 595 and 148 of 733, and it is included in those output totals. These counts come from a single run, so the freelancer should add up `output_tokens` and `thinking_tokens` per turn in her own agent to get figures for her workload.